**Q: Our Salesforce stage names have changed over the years. How does the Common Room roi-attribution skill find all of them?**

It filters to the intended opportunity type first, since most workspaces are mostly renewals. It then reads stage values from up to 50 opportunities created in the last 6 months and repeats `stringListFilter none [stages seen so far]` until nothing returns. The process runs once more for an older window, because stage names drift: "7 - Closed Won" can become "Closed Won".

Each candidate value is confirmed with a count. The skill uses the same filter plus `stringListFilter any [value]`, properties `["recordCount"]` and `limit` 1, and reads `total`.